A shared HTTP wrapper for Claude calls, published for other developers, attaches a fixed set of beta headers to everything. One user reports 400 errors and mentions that their organization is HIPAA-enabled. Turning off the wrapper's status-line option, which changes only the display setting, doesn't help.

The header is the trigger. `thinking-display-titles-2026-12-01` enables thinking titles, the beta Messages API feature that streams short lines about what Claude is working on. Titles are not eligible for HIPAA, so any request from a HIPAA-enabled organization that sends this header returns a 400 error.

The fix has two parts. The wrapper must omit the header for that user, and it must set `thinking.display` to something other than `"titles"`. Dropping only the header fails too, because `"titles"` without the beta header also returns a 400 error.